Technical writing that guides a reader from idea to idea, with items woven into sentences in place of bullets or numbers, is something you can ask Claude for directly. The sample prompt that does so closes with this aim:

```text
Your goal is readable, flowing text that guides the reader naturally through ideas
rather than fragmenting information into isolated points.
```

It is enclosed in `<avoid_excessive_markdown_and_bullet_points>` tags. Use it with care, since on some models this much strictness suppresses structure the material requires. Claude Fable 5.1, which already formats sparingly, is one such case.